**Our leadership mostly cares about goals and results. Am I right that the Dragonboat plugin for Claude handles OKRs and outcome tracking too?**

Yes, according to Dragonboat's listing in the Claude marketplace, both ends are covered. Under the heading of strategy and steering, the listing says teams can create goals and OKRs, get updates on progress, and analyze and adjust investments. Under outcomes, it says the plugin can automate outcome tracking, spot opportunities, and spot strategic or investment risks. Investments therefore appear twice: as something to analyze and adjust while steering, and as a source of risk to watch when reviewing outcomes. These are the capabilities that the listing claims for the plugin.